**The Entra issuer URL already contains my tenant ID. Isn't `claims.tid` in the Anthropic federation rule redundant?**

You're right that the issuer URL pins the tenant. In Workload Identity Federation for the Claude API, adding `claims.tid` to a Microsoft Entra federation rule is defense in depth: it protects against configuration drift if someone later edits the issuer record. Put it in the rule's `match` block next to the object ID:

```json
"claims": {
  "oid": "9f8e7d6c-1a2b-3c4d-5e6f-...",
  "tid": "<TENANT_ID>"
}
```

Use the managed identity's full object ID for `oid`. The `tid` match does not identify a specific workload, so keep the `oid` match as well.